**Q: Say our systems don't link a benchmark to a household, or give no returns at all. What goes on the performance line of the drift report in Claude for Financial Advisors?**

A placeholder goes there. The portfolio-rebalance-review skill's drift-analysis template normally shows QTD (quarter to date), YTD (year to date), 1-year and 3-year returns net of fees against the assigned benchmark, as the originating system or document states them. A report the advisor uploaded or pasted counts.

When that data does not tie a benchmark return to this household, the template writes "— pending assigned benchmark" in place of that return. When nothing connected or supplied gives performance at all, it writes "— pending [system]".